**Which requests a Claude Tag Bundle Domain covers**

An allow or block entry on a Claude Tag Bundle, known as a Bundle Domain, applies to the requests that satisfy all of its matching fields; fitting only some of them is not enough. Clients state the requests to cover with `BetaClaudeTagBundleDomainMatchParam` or with `BetaClaudeTagBundleDomainMatchUpdate`, the latter keeping any omitted field as it was. The beta Claude API object that describes a Bundle Domain's coverage is `BetaClaudeTagBundleDomainMatch`.